One-to-one DMs (direct messages) with Claude Tag, which is Claude in Slack, are available only to users whose seat qualifies. Either of these qualifies:

* A seat that includes Claude Code.
* On the Enterprise plan, Cowork access on a **Standard** seat or a usage-based **Chat** seat.

Channels are different. An `@Claude` mention in a real Slack channel works regardless of the user's seat type.